Dmitri builds an internal coding agent with the Agent SDK. A function in his app checks each incoming request against the team's list of allowed tasks. When the list service slowed to a crawl, users got a message saying their request was stopped, and Dmitri wondered why it hadn't simply gone through.

His function is an Agent SDK callback hook on the `UserPromptSubmit` event, which runs before Claude processes a prompt. If such a callback reaches its timeout, the prompt is blocked, and the message names the hook and the timeout. The reason is that a callback at this point may be serving as a policy gate, and a gate must not fail open. The session itself continues.

This differs from Claude Code command, HTTP, and MCP tool hooks on the same event, where a timed-out hook lets the prompt through unless `onFailure: "block"` is set.